**Q: Two "cutoff" dates show up in the Claude Opus 5.5 specs. Which one should I care about, and do they differ?**

For Claude Opus 5.5 (`claude-opus-5-5`) they land on the same month: the reliable knowledge cutoff is June 2026, and the training data cutoff is also June 2026.

The reliable knowledge cutoff is the date through which a model's knowledge is most extensive and reliable, which makes it the figure to check when you are asking how current the model's knowledge is. Neither date equals the release date, which was September 22, 2026.

If June 2026 is too early for your application, Claude Opus 5.6, the current Opus model, has a reliable knowledge cutoff of October 2026.